**I assumed I'd pass `model`, `system` and `tools` straight into `sessions.create()` when I start a Claude Managed Agents run. That's how it works, right?**

That assumption is wrong. Passing `model`, `system` or `tools` as top-level fields to `sessions.create()` is a mistake, because those three are fields of `agents.create()`. In Managed Agents (beta), the agent is the persisted config that carries the model, system prompt and tools, and a session is a run that references the agent through its `agent` field, for example `agent: "agent_abc123"`.

Move those settings into your `agents.create()` call, store the returned ID, and have `sessions.create()` refer to it. If you need different values for a single session, Managed Agents has a separate mechanism for overriding the agent configuration for a session. Top-level session fields are not that mechanism.